An inventory agent at a bicycle parts wholesaler printed what looks like a supplier key, and the team's runbook says only "revoke cloud access." On Claude Models on Google Cloud (Anthropic managed), that does not stop an agent on Claude Managed Agents (beta). The runbook needs these steps:

1. Send `user.interrupt` by itself.
2. If the agent is scheduled, pause its deployment, or archive it to end the schedule permanently.
3. Rotate any possibly exposed key at the service that issued it, here the supplier.
4. If workflow runs are open, send a `user.message` asking the agent to stop them, because an interrupt ends no run.
5. Wait for the session to go `idle`. A running session cannot be archived or deleted.
6. Archive the session to keep its history, or delete it permanently.

Orders the agent already placed remain, because an interrupt does not undo what it did or sent.